A deputy general counsel reviews a junior colleague's new stock reply and finds a single caution at the top, telling users to ask a lawyer if things look unusual. He doubts anyone could act on it.

The legal-response skill in Anthropic's Legal Productivity Plugin (knowledge-work-plugins repository) covers this in step five of its Template Creation Guide, on escalation triggers. These are the conditions under which a template should not be used. The step poses two questions: what situations should not use this template, and what characteristics indicate that the matter needs individualized attention. It adds, "Be specific: vague triggers are not useful".

The skill's universal triggers, which apply to all categories, show concrete wording. Among them are an inquiry from a regulator, government agency or law enforcement, and a response that could create a binding legal commitment or waiver. The colleague's caution needs conditions as definite as these.